**Where the ID for validating and attaching comes from**

Validating a customer-managed encryption key (CMEK) and attaching it to a Claude Platform workspace both require an identifier with the `ekey_` prefix. It arrives in the Admin API response to the create call, such as `{"type": "external_key", "id": "ekey_<id>", "display_name": "<friendly-name>"}`. The value in the `id` field is called the external key ID, and the Python SDK exposes it as an attribute.

```python
client = anthropic.Anthropic()

external_key = client.organization.external_keys.create(
    display_name="<friendly-name>",
    geo="us",
    provider_config={"type": "aws", "kms_arn": "<key-arn>"},
)
print(f"id: {external_key.id}")
```